A false pass is the expensive error in the model × effort cost walk, the eval-driven search for the cheapest Claude configuration that clears a quality floor. A lucky pass sets the incumbent cost c* and prunes the true winner. A fail on a lower tier reveals nothing about whether the pass above it was real, and the final confirm catches the mistake only after the pruned cells are gone. In one measured case, a winner passed at 11 of 20 on one repeat and later drew 6 of 20 on the identical configuration.